**Is there a way to watch my uncommitted changes while Claude Code is editing, without switching to another terminal?**

Yes, since Claude Code 2.1.260. That release added a diff panel that opens next to the conversation when you are in fullscreen mode. It shows your uncommitted changes as Claude makes its edits, and you turn it on or off with the `/diff` command.

Fullscreen mode got a second change in 2.1.260 that is worth knowing about. Pressing `ctrl+l` or `cmd+k` there was changed to clear the transcript view, much as `clear` does in a terminal. The earlier messages remain reachable: scroll up and you will see them.